Being unable to share a Claude Science chat where Claude ran code, on a Team or Enterprise plan, points to an organization setting that is off. Such a chat needs **Share chats**, **Share cloud sessions**, and **Share chats that use connectors**, the last one whether or not a connector was involved. Sending it beyond the organization adds **Share chats externally**, which starts out disabled. All four are found in **Organization settings > Data and privacy**.